**Q: My script is one sentence long. With the QuickDesign skill, shouldn't Claude drop down to `seedance-2.0-i2v` for something that short?**

No. The QuickDesign skill specifically tells Claude not to downgrade from `seedance-2.0-r2v` (Seedance 2.0 Reference-to-Video) to `seedance-2.0-i2v` on the grounds that a script is "short enough". Its reasoning is that R2V handles single shots of 4 to 15 seconds just as well as it handles multi-segment videos, and the skill describes R2V as having strictly more capability. A brief spoken line is therefore still an R2V job. Claude leaves R2V only when you explicitly ask for another model or when R2V has been removed from the registry.